**The Rivet Event-Driven API Orchestrator pattern for Zoom backends**

The Zoom plugin is a partner-built Claude plugin for planning, building and debugging Zoom integrations, kept in the anthropics/knowledge-work-plugins repository on GitHub. One of its use-case guides, "Rivet Event-Driven API Orchestrator", describes a Node.js backend built with Rivet. The backend does two jobs. It handles webhook events, which are notifications that Zoom sends to the service, and it performs actions through the Zoom REST API. Typed module clients from Rivet are the means of combining the two.

The architecture has five stages in a fixed order. Zoom Events come first and arrive at Rivet's `webEventConsumer`. From there they pass to the application's business logic. The business logic then uses Rivet's `endpoints.*`, and those calls reach the Zoom APIs. Rivet therefore appears twice in the path, once on the inbound side for events and once on the outbound side for API calls, with the developer's own logic between them.

The guide gives three situations in which to use this design. The first is a single service that needs both event-driven workflows and API calls, which corresponds to the inbound and outbound halves of the architecture. The second is a wish to reduce custom boilerplate for OAuth, the authorization protocol, and for webhooks. The third is a project that composes multiple Zoom surfaces, and the guide names five of them: Team Chat, Meetings, Users, Phone and the Video SDK API.